A corporate development associate has two spreadsheet templates to fill this week. One arrives with the target company's numbers already typed in, while the other is blank and says to pull figures from the company's annual and quarterly reports filed with the SEC. She wants to know whether the same instructions cover both.

Only the second template needs the SEC Filings Data Extraction Reference. That file, `references/sec-filings.md`, belongs to the 3-statement-model skill inside the model-builder agent plugin in Anthropic's GitHub repository anthropics/financial-services. It is meant to be consulted only when a model template specifically requires pulling data from SEC filings, meaning the 10-K and the 10-Q. When a template provides its data directly, or draws on some other data feed, the reference is not needed. For her pre-filled template she can skip it entirely.